**We manage Claude Enterprise limits for lots of groups, and handling increase requests one at a time is eating my week. Is there a way to script this?**

The Admin API is meant for that situation. Anthropic described it on July 2, 2026 as a way for Claude Enterprise organizations that manage limits across many groups to move cost-control workflows into scripts, so that controls scale with the organization. Three workflows were named: automating reviews of limit-increase requests, identifying members who are close to their spend limit, and flagging usage that is changing rapidly. All three can be done at scale. The Admin API is separate from the Analytics API, which finance and IT teams use to pull usage and cost data into their reporting tools.